Each time Wei starts on a new feature, he opens the team's design document in another window, copies all of it and pastes it into Claude Code above his instructions. His team's MCP server already offers those design documents as resources, meaning read-only data such as a document.

Attaching the resource replaces the copying. In Claude Code, Wei types `@` in his message and picks the design document from the menu, and Claude Code adds the resource's contents to the message. He then writes his instructions as usual, and the document arrives with them.

The attached resource shows the data as it was when the message was sent. Claude can also find and read resources itself in Claude Code, through built-in tools, but attaching one is how Wei makes sure Claude has it.